**Outgrowing the on-device model**

*Our notes app runs on Apple's local model, but long documents are too much for it. Does adding Claude mean rewriting everything?*

No rewrite is needed. Claude for Foundation Models, a Swift package in beta for OS 27, lets Claude run through the same `LanguageModelSession` API, so only the `model:` argument changes:

```swift
let model = ClaudeLanguageModel(name: .sonnet5, auth: auth)
let session = LanguageModelSession(model: model)
```

Your app decides per session which model to pass. Apple's on-device model is fast, private and available offline, but it is sized for lightweight tasks, so leave those where they are. Send work to Claude when it needs larger context, as your long documents do, frontier reasoning, or server-side tools such as web search and code execution.